Subscription, cleanup and layout for Canvas API video are gathered into one class in the Zoom plugin's Windows example for the Zoom Video SDK (`video-rendering.md` in `anthropics/knowledge-work-plugins`). The local user's video is handled by `SubscribeToSelf()`. Remote users go through `SubscribeToUser(user)` and `UnsubscribeFromUser(user)`. Cleanup is `UnsubscribeAll()`, and layout is `UpdateLayout()`. Creating an instance requires a parent `HWND`, which is a Windows window handle, and an `IZoomVideoSDK*`. The class is `VideoCanvasManager`:

```cpp
VideoCanvasManager(HWND parentWindow, IZoomVideoSDK* sdk);
```